**Where server-side work appears in a Messages trace**

Work that the Claude API does while handling a Messages request shows up as OpenTelemetry child spans. Each compaction gets an `anthropic.compaction` span. Each use of a server tool or MCP connector tool that the API runs gets a tool span. There are also `anthropic.model_request` spans and MCP client spans, though MCP client spans for tool calls aren't in this group. The parent of all of these is the API's `anthropic.messages.create` span.